**What an MCP server gives Claude**

MCP is short for Model Context Protocol, an open-source standard. An MCP server is the piece that connects Claude to an API, and it can connect Claude to any API you have access to. That includes an API your own team built.

Once the server connects Claude to the API, Claude can use that API in three places:

1. in chat,
2. in Claude Code, and
3. in apps you build with the Claude API.

Consider a company whose API books meeting rooms. With an MCP server for that API, an employee can ask Claude in chat to book a room. A developer working in Claude Code can have Claude use the same API, and an app that the company builds with the Claude API can have Claude use it as well.

The reach of the server extends past Claude. Since the protocol is an open-source standard, any AI assistant or code editor that supports MCP can use the same server. The condition is MCP support: the assistant or editor in question has to support the protocol. When it does, the server written to give Claude access to the room-booking API is usable from that assistant or editor too.